**Decision guide: manifest or bootstrap endpoint for Claude Office add-in settings**

The Claude Office add-in can take settings from its manifest, generated by `build-manifest.mjs` in the `claude-for-msft-365-install` plugin, and from a bootstrap endpoint. A bootstrap endpoint is an HTTPS endpoint that the customer hosts and names in the `bootstrap_url` manifest key. At startup the add-in fetches that URL exactly as written and receives per-user JSON containing provider keys, `mcp_servers` and `skills`. For that user, the response overrides the manifest's values.

**If everyone should see the same MCP servers,** put `mcp_servers` in the manifest, where one list applies org-wide. The value is a JSON array of customer-hosted MCP servers that the add-in connects to directly, and each entry has the shape `{url, label, headers?, discover?}`. An entry with `headers` uses static auth, while an entry without them triggers OAuth discovery. Templates such as `{{gateway_url}}` pull other config keys into `url` and `headers` values. Since the JSON sits inside a shell argument, single-quote it:

```bash
mcp_servers='[{"url":"{{gateway_url}}/deepwiki/mcp","label":"DeepWiki","headers":{"Authorization":"Bearer {{gateway_token}}"}}]'
```

**If users need different MCP server lists,** serve them from the bootstrap endpoint.

**If all telemetry goes to one OpenTelemetry collector,** set the `otlp_*` keys in the manifest, which applies that collector across the organization.

**If telemetry must be routed per user,** use the bootstrap endpoint again. Anthropic's Entra app doesn't carry the `otlp_*` keys as extension attributes, the per-user values that otherwise ride inside the Entra token.